A call to `DELETE /v1/files/{file_id}` that removes a file shows up afterward in the Claude Compliance API activity feed. The record points to the removed file through `file_id`, which holds that file's tagged ID. This record is the `PlatformFileDeleted` object, and its type value is `platform_file_deleted`. Passing that value in the `activity_types[]` filter lists only file deletions:

```
GET /v1/compliance/activities?activity_types[]=platform_file_deleted
```